A coding agent reminds Claude of the time left before a deadline, one turn at a time. To keep things tidy, the developer regenerates old reminders with a fresh timestamp on each request and deletes stale ones.

The Claude Messages API has turn-scoped system messages for this: a `role: "system"` message with `clear_at: "next_user_message"` stops rendering once the next user message arrives. It needs the beta header `mid-conversation-system-clear-at-2026-08-21` in `anthropic-beta`.

```json
{"role": "system", "content": "Ten minutes remain.", "clear_at": "next_user_message"}
```

Such a message holds text only. It can't carry `tool_addition`, `tool_removal`, `output_config` or `cache_control`. After it clears, it has to remain in `messages` byte-for-byte on later requests, so both the rewriting and the deleting must stop. The agent stores each reminder as sent and appends a new one when needed. Cleared reminders add no input tokens.